A Claude Desktop deployment configuration is numbered from 1, and the number rises by one with each change to its content or status, so disabling an active configuration advances it just as a content change does. The Compliance API feed (`GET /v1/compliance/activities`) reports the post-update number as `version` in the `claude_desktop_deployment_configuration_updated` activity. Whether the configuration is being delivered to members' desktop apps (`"active"`) or is `"disabled"` after the update is given by that activity's `status` field, which can also be `"unspecified"`.